**If one service of ours adopts Claude's message threads, does that change the ZDR status of the other features we use?**

It doesn't. Message threads (Messages API beta, header `message-threads-2026-08-12`) are not themselves eligible for zero data retention (ZDR), but using them has no effect on your use of other ZDR-eligible features.

Here is how a thread's contents are handled. The conversation, system prompt and tools sit in memory, encrypted under a server-managed key, and are never written to durable storage. Deletion happens no more than 1 hour after the thread's last use. That 1-hour ceiling holds regardless of the expiry time that the API set for the thread.